**Keeping a connector's server out of members' Microsoft 365 data**

An MCP server connected through Claude for Government would gain access to members' Microsoft 365 data if the administrator entered a Microsoft Graph scope, for example `Mail.Read`, while setting up sign-in. To avoid that, the administrator supplies whatever scope the server's own API expects, such as an `api://` scope belonging to an app registered in the tenant. The value in question is the scope given for a connector that authenticates with **OAuth (pre-registered app)**.